Much of the code behind a dairy farm's herd assistant is plumbing: a loop that executes milk-yield lookups, handlers for notes kept between chats, logic that picks a moment to summarize, and logging pasted around every request.

The Anthropic SDKs can take over all four jobs. The tool runner runs the app's tools when Claude calls them and sends the results back. Memory tool helpers handle the interface and tool-use loop of the memory tool, which stores information across conversations, so the developer supplies only the storage. The tool runner compaction helper, a method on the tool runner, sends the compaction (summary) request once the current turn and its tool calls finish. SDK middleware is a hook that runs custom code before each request is sent and after its response is received, which suits the logging.